Leila, a research assistant, inherited a half-finished scVI notebook from a colleague who left the lab. She doesn't know the order in which the steps should run, the settings look arbitrary, and the results seem off. Searching forums has eaten two afternoons.

The scVI-Tools skill bundle for Claude addresses all three problems. For each scvi-tools model it covers, the bundle provides step-by-step workflows, parameter tuning guidance and troubleshooting. That includes scVI as well as models such as SCANVI, DestVI, PeakVI, TotalVI, MultiVI and contrastiveVI. It comes as a single skill, downloaded as a ZIP file and installed in Claude Code or Claude.ai. Leila adds the scvi-tools skill, asks Claude to walk her through the scVI workflow, then asks how to tune its parameters and how to troubleshoot the odd output.